The developer of a coffee roaster's wholesale assistant tries to overwrite a roast note by passing its file name to an edit call, and cannot find where the name is supposed to go.

Claude Managed Agents memory stores (public beta, header `agent-memory-2026-07-22`, which the SDK adds) hold small text files called memories, and the two write operations address them differently. `memories.create` identifies its target by path and makes a new memory there. `memories.update` identifies its target by the `mem_...` ID and changes a memory that already exists. In the Python SDK:

```python
mem = client.beta.memory_stores.memories.create(
    store.id,
    path="/roasts/house_blend.md",
    content="Medium roast, shipped Tuesdays.",
)

client.beta.memory_stores.memories.update(
    mem.id,
    memory_store_id=store.id,
    content="Medium-dark roast, shipped Tuesdays.",
)
```

A `path` passed to `update` renames the memory; the ID is what selects it. Calling `create` on an occupied path returns `409` (`memory_path_conflict_error`).